Dispatchers at a trucking company want a "view plan" link next to each job in which an agent combs through hundreds of maintenance reports. The developer assumes some read-only call returns the plan and spends an afternoon hunting for it.

No such call exists. In Claude Managed Agents (beta), the plan is a dynamic workflow, which the agent writes and executes as a workflow run. The Claude API returns that workflow on no stream and no endpoint. The one way to its text is to ask the agent that wrote it, with a `user.message` in the same session once the work is done. That request is a paid turn, and the reply is the agent's own copy, not a record.

For a link that costs no turn, the developer can show the names and descriptions of the run and its phases from `workflow_run.created`.